**Worked example: tagging a claude.ai project after its upgrade**

A support team has a classic claude.ai project with tags on it. The project is upgraded, and afterward an administrator uses the project tag endpoints (beta) to add a new tag, sending the classic ID saved in an old spreadsheet. The ID is accepted, but the team's new work doesn't count under the new tag. Here is why, step by step.

**The upgrade left two projects.** The classic project was archived, and an upgraded project was created in the new projects experience with an ID of its own. The endpoints accept either ID, which explains why the old one still worked.

**The tag landed on the classic project.** New work runs in the upgraded project. A tag set through the classic ID after the upgrade remains on the classic project and is not passed along.

**The fix needs the upgraded ID.** No field maps a classic ID to its upgraded counterpart. The administrator opens the upgraded project in claude.ai and copies the URL segment after `/project/`, leaving off any question mark and what follows it. The CSV export from the spend by project or tag page, the Claude Enterprise Analytics API, or the Compliance API could also supply the ID. Setting the tag with this ID covers the new work.

**The earlier tags need a look.** An upgraded project normally receives the classic project's tags. For upgrades on or before November 30, 2026, tags might have to be added again, so the administrator checks the upgrade date and the tags now present.

**Some usage stays with the archived project.** Chats and sessions that began before the upgrade keep counting under the classic project and its tags. The tag that was set with the old ID sits on the project where that older usage is counted.